**Troubleshooting: work that outlives a deleted conversation in Chat and Cowork unified**

These entries apply to Enterprise organizations using the new unified Claude experience, named Chat and Cowork unified in admin settings, in which a chat moves into a cloud session when a task calls for agentic work.

*Symptom: a scheduled task keeps running although the conversation that created it is gone.*
This is expected. Scheduled tasks and their runs fall outside custom data retention, and deleting the originating conversation doesn't stop them. To stop them from running, an admin turns off Scheduled tasks in Organization settings. Check the scope first: the setting disables remotely executing scheduled tasks for the entire organization, and users can't create new scheduled tasks in the cloud while it is off.

*Symptom: a Cowork cloud session is still listed after the retention period has passed.*
Find out how the session began. A session that Claude started inside a conversation is deleted along with that conversation, transcript included, and the deletion completes in the background after the conversation is removed. A Cowork cloud session that the member started directly, in a project or outside one, isn't subject to custom data retention. It is kept until the member deletes it.

*Symptom: old Cowork history is still on a member's laptop.*
Custom data retention doesn't reach Cowork history stored on a member's computer.

*Symptom: Claude Code transcripts weren't removed on the schedule set for chats.*
The setting doesn't cover transcripts or memory kept by products outside chat and Cowork. Claude Code, including Claude Code on the web, and Claude Tag are both among those products.